**Q: Verification skill in Claude Code: what steps does it run?**

A verification skill is a packaged procedure that checks a change after Claude finishes it. It does four things:

1. It runs the test suite.
2. It reads the diff.
3. It checks that no test was weakened just to make things pass.
4. It reports pass or fail and attaches the evidence.

Say you ask Claude to refactor a module. When the refactor is finished and matches the skill's description, those four steps run without a request from you, and what you get back is a verdict with the evidence behind it.